**Q: How do I attach a GitHub repo and a few input files to a session when the sandbox is on my own hardware? In the cloud environment I used session resources.**

You handle both yourself. The `file` and `github_repository` session resources in Claude Managed Agents (beta) belong to cloud environments, where Anthropic runs the container and manages the mounting. A self-hosted sandbox, where your worker program carries out the agent's bash and file tool calls on your infrastructure, doesn't support either resource type. Staging the input files becomes your job, and so does mounting your GitHub repository. If an agent depends on those two resource types today, plan that work before you point new sessions at a `self_hosted` environment.